Quantities carry their unit with them when a developer tunes how the Claude API clears tool results. A start point of 30,000 tokens is `"trigger": {"type": "input_tokens", "value": 30000}`. Retaining three tool uses is `"keep": {"type": "tool_uses", "value": 3}`. A floor of 5,000 tokens is `"clear_at_least": {"type": "input_tokens", "value": 5000}`. Exempt tools have no unit, so they appear as a simple list: `"exclude_tools": ["web_search"]`. These fields belong to `clear_tool_uses_20250919`, the tool result clearing strategy in context editing (beta, header `context-management-2025-06-27`).